**Q: My storage layer keeps only text and tool calls from Claude's replies. Is there a case where dropping the thinking blocks isn't allowed?**

Yes: during a tool loop. A tool loop is the exchange in which Claude calls a tool and your application returns the result so that Claude can continue. There, the Claude API requires you to store the thinking blocks, the parts of the response that carry Claude's thinking, and send them back.

Extend your storage layer so that it saves those blocks along with the tool calls. In turns outside a tool loop, sending thinking blocks back is recommended rather than required, because the models that keep earlier blocks use that reasoning.